**Fable, Opus, Sonnet and Haiku, but no Mythos**

A team that compacts conversations on demand with a Claude Mythos model on the Claude API would need a different family on one AWS offering. There, the Messages API provides on-demand compaction (beta, application-triggered summaries) for Claude Fable 5, 5.1 and 5.2; Claude Haiku 5.5; Claude Sonnet 4.6, 5, 5.5 and 5.6; and Claude Opus 4.6, 4.7, 4.8, 5, 5.5 and 5.6, with every Mythos version absent. That offering is Claude Platform on AWS.